**Q: API endpoints: which tests does Anthropic's testing-strategy skill call for?**

Three kinds, each matched to a different concern. The testing-strategy skill, part of the Engineering plugin in Anthropic's repository anthropics/knowledge-work-plugins, assigns unit tests to the business logic, integration tests to the HTTP layer, and contract tests to the API's consumers. Contract tests check that an API still provides what the clients calling it rely on.

The skill's own line reads: "Unit tests for business logic, integration tests for HTTP layer, contract tests for consumers". API endpoints are one of four component types for which the skill gives a strategy; the other three are data pipelines, frontend and infrastructure.